**Annotating transports, proxies and PDF blocks after the upgrade**

Code that annotates transports or proxies with `Transport`, `AsyncTransport` or `ProxiesTypes` takes the `httpx2` names instead once it runs on `anthropic` 1.x for Python. A beta PDF block formerly typed as `BetaBase64PDFBlockParam` is now typed as `BetaRequestDocumentBlockParam`. Bytes once passed through `body=` go through `content=`, and the constant that 0.x called `READ_MAX_BYTES` is spelled `DEFAULT_MAX_FILE_BYTES` in Claude API code on 1.x.

```python
content=payload   # was body=payload, when payload is bytes
```